**Valuation Analysis pages in the initiating-coverage report**

Valuation Analysis occupies pages 31-40 of the report laid out in the Task 5 (Report Assembly) reference of Anthropic's initiating-coverage skill, part of the anthropics/financial-services repository. The reference gives Valuation Methodology a length of 800-1,200 words. It then lists these parts with their own word ranges: DCF (discounted cash flow) Analysis at 300-400, Comparable Companies at 300-400, Precedent Transactions at 200-300 and only if applicable, Valuation Reconciliation at 200-300, and Price Target & Recommendation at 300-500.